The **Microsoft Foundry sign-in** row appears in Claude Code's `/status` output when Claude Code signs developers in with in-app Entra ID sign-in, which an administrator configures in the Enterprise Admin Console. For a signed-in developer, the row shows `signed in` and `login.microsoftonline.com`. It also lists the developer's Microsoft Entra ID account, on the condition that Microsoft's access token names the account.